The Finance & Accounting plugin from Anthropic is installed in two steps from the command line. The first command adds the GitHub repository anthropics/knowledge-work-plugins as a plugin marketplace. The second installs the plugin named `finance` from that marketplace, using the identifier `finance@knowledge-work-plugins`.

```bash
claude plugin marketplace add anthropics/knowledge-work-plugins
claude plugin install finance@knowledge-work-plugins
```